For trials in which participants must be screened, two points need settling: how screening participants differs from enrolling them, and whether a separate screening consent form will cover the screening procedures. Both appear in the list of guidelines for Sections 5.1 (Inclusion Criteria) and 5.2 (Exclusion Criteria) of the NIH/FDA clinical trial protocol template, which the clinical-trial-protocol skill in the anthropics/healthcare repository includes as an asset.